A colleague asked to double-check a brief sees a beneficiary name and wants to verify it herself. She needs to know which system reported it and where to look.

The estate-and-tax-brief skill in Anthropic's Claude for Financial Advisors plugin tells Claude to preserve that trail so an advisor or reviewer can check each value. A citation stays beside its value or in a numbered note under the table. It names the system, keeps its citation id and page, and has nothing shortened except the document's name.

Links returned under `sources:` go whole beside the system's name in set places: the Actual titling / beneficiary cell for account systems, the first line of the part a read fills (CRM recap, estate plan, tax look-back), or the "Nothing found" sentence or "— pending [system]" marker when no value came back. They never form a separate list.